An engineering manager has a freshly generated map of file dependencies for an upcoming port, and he wants an independent check before the team relies on it. He also wonders whether the checkers can simply run on whichever model the session already uses.

The Claude Code Migration Kit answers both points in `prompts/01-dependency-map.md`. Two "skeptic reviewers" verify the dependency map. They work in parallel, with separate contexts and disjoint samples, so neither sees the other's work or files. They run on the model given in the `[reviewer model]` placeholder, which comes from the Model plan signed off at the feasibility gate. Letting the reviewers inherit the session's default model instead counts as a deviation from that plan, and the prompt says to log it.